**Lab exercise: watch SIGTERM reach three kinds of worker**

*Goal.* Learn who handles shutdown signals for a self-hosted worker in Claude Managed Agents (beta). A worker claims a work item for a session and runs that session's tool calls.

*Setup.* Docker follows its stop signal with SIGKILL after 10 seconds by default, so raise the limit first:

```bash
docker run --stop-timeout 60 <worker-image>
# Python worker
docker run --stop-timeout 210 <worker-image>
```

With an orchestrator, use the same number of seconds as the termination grace period.

*Trial 1: the `ant` CLI.* Start a session, wait for a tool call to begin, and send SIGTERM. You wrote no handler, yet the CLI cancels the call, posts an error result for it, and sets the work item to `stopped`. It treats SIGINT the same way.

*Trial 2: a standalone SDK worker.* `EnvironmentWorker` registers no signal handlers, so a signal cancels it only through your code. Add a handler for SIGTERM and SIGINT that cancels the worker, then repeat the trial.

*Trial 3: an SDK worker inside a webhook server.* Leave the signals to the server, because the worker must not take them over. Cancel the worker from the shutdown hook that the server already has.

*Trial 4: SIGKILL.* Use a throwaway session for this one.

*Compare.* In each canceled trial, the worker shuts its session down before it exits, as it would for a stopped session. In the last trial no teardown runs, and memory store edits that had not synced are lost.